**Windows, Claude Desktop on 3P, brokered Entra login failing. Where are the broker events?**

Open Event Viewer and go to **Applications and Services Logs → Microsoft → Windows → AAD → Operational**.

On Windows, the OS identity broker is Web Account Manager (WAM), the built-in Microsoft sign-in component that ships with Windows 10 and later. During a brokered Microsoft Entra sign-in, Windows shows its own account picker and WAM issues the token. WAM writes its diagnostics outside Claude Desktop, and its events appear in that AAD Operational log. Claude Desktop's own log records when the brokered sign-in was attempted and the error it returned, so you can use that time to find the relevant events in Event Viewer.